**Slash commands in the PayPal plugin for Claude**

The PayPal plugin for Claude, listed in the Claude plugin marketplace, includes five slash commands:

```
/doctor
/explain-error
/sandbox
/setup
/test-accounts
```

`/doctor` diagnoses integration issues, `/explain-error` explains a PayPal API error code or message, `/sandbox` shows sandbox setup resources, `/setup` configures the plugin, and `/test-accounts` shows sandbox test accounts along with testing tips.